**Q: I'm new to e-signing tools. Once a document goes out through Jotform Sign in Claude, I figure the plugin's job is finished and I have to chase people to learn whether they've signed. Am I right?**

That's mistaken. The Jotform Sign plugin for Claude covers the stage after sending as well. One of the key features on its Claude marketplace listing reads "Track document status and manage signed documents in one place." So the plugin lets you follow where a document stands after it has gone out for signature, and it lets you manage documents once they are signed. The plugin's list of tools includes one named `get_signing_status`, alongside `send_for_signature`.